A print shop owner setting up a proofreading tool faces a blank box asking for a monthly amount. He asks the developer whether skipping it lets the tool spend freely during election-flyer season.

The box belongs to Linked billing, the Claude API beta feature where a customer's Claude organization pays for an app's usage. On the **Set a monthly spend limit** screen, the amount field starts empty and takes the app's spend cap in whole US dollars.

Skipping means clicking **Continue without a limit** and confirming, and it doesn't guarantee unlimited spending. It saves no new cap. A cap that the shop saved earlier for this app still applies, and without one, the shop's default cap applies. Other rules apply until the app is live. For a known ceiling, the owner can type an amount.